"Models / enums" is the last of three groups in the Zoom Video SDK Flutter module map, a reference in the partner-built Zoom plugin for Claude (anthropics/knowledge-work-plugins). The map puts three kinds of item in it. Status enums come first and cover recording, live stream, network and device. Error enums and failure reasons come next. The third kind is session quality/statistics objects. Individual enum or object names are not given in the map.